`/close-month` and `/tax-prep` are two skills in Claude's Small Business plugin that prepare material for an accountant. `/close-month` closes the books, updates the cash forecast and writes the close packet, running `month-end-prep`, `cash-flow-snapshot` and `report-builder`. `/tax-prep` makes sure the books are closed and then prepares quarterly taxes or a 1099 list, running `month-end-prep` and `tax-season-organizer`.